**Q: Am I right that the example deployment-orchestrator agent attaches the deployment plan to its Slack message?**

Yes, the plan is passed as `metadata`. The deployment-orchestrator agent in the sample `enterprise-devops` plugin, from the plugin-structure skill of Anthropic's plugin-dev plugin, states that it sends updates via Slack and PagerDuty, and it shows code for the Slack side:

```javascript
const { SlackClient } = require('${CLAUDE_PLUGIN_ROOT}/lib/integrations/slack')
await SlackClient.notify({
  channel: '#deployments',
  message: 'Deployment started',
  metadata: deploymentPlan
})
```

`SlackClient` is loaded from the plugin's shared `lib/integrations` folder through `${CLAUDE_PLUGIN_ROOT}`, the portable path reference for Claude Code plugins. The `notify` call takes one object with three keys: `channel`, `message` and `metadata`.